To get a tree such as a folder hierarchy from Claude structured outputs, ask for a flat array and have every item identify its parent. An item can look like this:

```json
{
  "type": "object",
  "properties": {
    "folder": { "type": "string" },
    "parent_folder": { "type": ["string", "null"] }
  },
  "required": ["folder", "parent_folder"],
  "additionalProperties": false
}
```

The flat form is needed because the feature lacks support for recursive schemas. The API returns a 400 for recursion through `$defs` or `definitions`. It does accept `"$ref": "#"` outside them, yet that acceptance doesn't make recursion supported. Claude 5.5 and earlier models differ on some schema rules.